An IT manager at a consultancy rotates the gateway token regularly. Each time, he emails staff asking them to log out of the Claude Office add-in, and each time people lose their saved Claude for Outlook conversations.

A bootstrap endpoint, which delivers connection settings to the add-in per user, can change some details with no log-out:

- the token of an LLM gateway connection
- the URL of an LLM gateway connection
- the API key of a Microsoft Foundry connection, provided the resource stays the same

His token rotation falls under the first item, so the emails can stop. Changing the URL has a side effect to plan for. A new LLM gateway URL delivered this way deletes nothing, but conversations in every app, including Outlook, stop appearing in chat history until the URL changes back.